# Claude Code's Road to General Availability, April to May 2025

Claude Code left its 0.2 series on May 22, 2025. Version 1.0.0, published that day, declared the product generally available and introduced two models, Sonnet 4 and Opus 4. Anyone asking when Claude Code reached general availability, or which Claude Code release brought Opus 4, arrives at the same answer: 1.0.0.

A follow-up, version 1.0.1, carried the same date. It added `DISABLE_INTERLEAVED_THINKING`, which gave users the option to opt out of interleaved thinking. It also improved how models were labeled, so that the name shown depended on the provider: Sonnet 3.7 for Bedrock and Sonnet 4 for Console. Two colleagues on different providers could therefore see different model names in the same Claude Code version.

Control over thinking had started seven weeks earlier. Version 0.2.44 (April 2, 2025) let a user ask Claude to make a plan with thinking mode through ordinary words in the prompt. The three phrases announced were "think", "think harder" and "ultrathink". The two thinking-related releases worked in different ways: 0.2.44 gave users words for requesting a plan made with thinking, while 1.0.1 gave them a named switch for declining interleaved thinking.

Access widened in the same period. With version 0.2.96 (May 1, 2025), Claude Code could also be used with a Claude Max subscription, three weeks before general availability. Support for the Claude Pro subscription came after the 1.0 milestone, in version 1.0.11 (June 4, 2025).

| Date | Version | Change |
|---|---|---|
| April 2, 2025 | 0.2.44 | Planning with thinking mode by keyword |
| May 1, 2025 | 0.2.96 | Usable with Claude Max |
| May 22, 2025 | 1.0.0 | General availability; Sonnet 4 and Opus 4 |
| May 22, 2025 | 1.0.1 | Interleaved thinking opt-out; provider-specific names |